**The modelPricing managed setting in Claude Code**

`modelPricing` is a managed setting in Claude Code that changes which prices are used when costs are reported. With it, three things use an organization's contracted rates instead of list price: the `/cost` command, the status line, and telemetry. This lets an organization show developers the prices it pays for the models they use. One of the affected places is this command:

```
/cost
```